The audit calendar is the time-keeping component of the compliance-tracking skill in Anthropic's Operations plugin, published in the GitHub repository anthropics/knowledge-work-plugins. Three kinds of entries go into it: upcoming audit dates and deadlines, timelines for collecting evidence, and remediation deadlines. It is one of four components, next to the control inventory, evidence management and gap analysis.